A freelance C++ programmer is hired by an animation studio to feed a rendered character into meetings in place of a webcam picture. Staring at an empty file, he needs to know which header to include and which methods his class must provide.

In the Zoom Meeting SDK for Windows, a virtual camera is a class that implements `IZoomSDKVideoSource`. The send-raw-data example in the Zoom plugin for Claude (anthropics/knowledge-work-plugins) begins it this way:

```cpp
#include <rawdata/rawdata_video_source_helper_interface.h>

class ZoomSDKVideoSource : public IZoomSDKVideoSource {
```

The class overrides five callbacks, which are methods the SDK calls. `onInitialize` delivers the object used to send frames. `onPropertyChange` reports the resolution and frame rate the SDK suggests. `onStartSend` signals that sending can begin, and `onStopSend` that it should end. `onUninitialized` is where the example clears the stored sender.